A hobbyist is building a personal app that tidies up which calendars appear in her own Zoom collection: adding an existing one, dropping another, and showing the full set. She searches for an admin-level permission and cannot find one.

These calls are Zoom Calendar's calendar list endpoints, which act on the user's own calendarList. In the Zoom plugin's granular scopes reference, in Anthropic's knowledge-work-plugins repository, they carry only unsuffixed OAuth scopes, with no `:admin` or `:master` variant:

```
calendar:write:calendar_list        Insert
calendar:delete:calendar_list       Delete
calendar:update:calendar_list       Update
calendar:read:calendar_list         Get
calendar:read:list_calendar_lists   List
```

She requests these strings exactly as written. The List scope ends in the plural `list_calendar_lists`, unlike the other four.